An analyst at an early-stage investment fund is sizing up health apps for people who live with long-term illness, and she wants evidence that a very small team can attract a real audience in that market. Juno is one data point. According to Anthropic's customer case study, Juno grew to more than 100,000 users after launching in October. Juno is an AI health assistant for people with chronic illness: users talk to it by voice or text about how they feel each day, and it turns those conversations into symptom patterns and doctor-ready summaries. Its voice and text agents run on Claude. A two-person team built and maintains the app using Claude Code, Anthropic's agentic coding tool, and the product took shape during Y Combinator's Spring 2026 batch.